Claude Opus 5.5 and Claude Fable 5.2 returned a 400 error in an Anthropic test when a request edited the system prompt or `tools` and also sent earlier thinking blocks back. Timing did not help: the error came even on the first request after a compaction triggered at a token threshold. Sending such changes in `messages`, where the platform supports it, is the recommended alternative on models that run the prefix check.